A colleague tells Wen that a new Claude Code plugin was added to the team's marketplace an hour ago. Wen's machine has `DISABLE_AUTOUPDATER` set, and she worries that her local list of plugins is too stale to include it.

Naming the marketplace in the install solves this:

```bash
claude plugin install name@marketplace
```

With the `name@marketplace` form, both `claude plugin install` in the shell and `/plugin install` in a session refresh the local copy of that marketplace's catalog before the lookup. The refresh doesn't depend on the marketplace's auto-update setting or on `DISABLE_AUTOUPDATER`.

If the refresh fails, the install proceeds from the cached catalog, and `claude plugin install` reports `marketplace not refreshed`. Claude Code also skips the refresh in some cases, for example when the marketplace was refreshed within the last 30 seconds or `CLAUDE_CODE_DISABLE_NONESSENTIAL_TRAFFIC` is set.